**Q: We run ads on TikTok and Google. What does growth-pulse call for each?**

The two are handled differently in growth-pulse, a skill in Anthropic's Small Business plugin. For TikTok Ads it uses the native connector. It calls `advertiser_info_get` first to confirm the account, then `report_integrated_get` at campaign level for the last 7 days and the prior 7. That pull covers spend, impressions, clicks, results and cost per result. The reads and traps are the same as in the plugin's `ad-manager` skill, which Claude is told to read before the first call.

Google Ads is not wired into growth-pulse. Its connector lives on `ad-manager`, so growth-pulse asks the owner for a CSV export instead.